**The narrow job of transcript grading**

Transcript grading, which scores what a Claude agent said during a run, gives the weakest signal in an agent eval. Its use is limited to process guardrails, for example confirming that the agent asked before deleting something or did not leak a secret. The main result comes from a programmatic check of the end state, meaning what the agent left in its workspace. A model judge has its own reserved role: taste dimensions that such a check can't see, including readability, minimality and the PR description.